**How to swap the model and drop the system prompt for one session (Claude Managed Agents, Python SDK)**

Suppose you want to see how an existing agent behaves on `claude-sonnet-5-6` with no system prompt, and you don't want to edit the agent. Claude Managed Agents, which is in beta, supports this through an overrides object passed as `agent` when you create the session.

```python
override_session = client.beta.sessions.create(
    agent={
        "type": "agent_with_overrides",
        "id": agent.id,
        "model": {"id": "claude-sonnet-5-6"},
        "system": None,
    },
    environment_id=environment.id,
)
print(f"Model: {override_session.agent.model.id}")
print(f"System: {override_session.agent.system}")
```

1. Identify the base agent with `id`. The call gives no `version`, so the latest one is used.
2. Supply the new `model` object. It takes the place of the agent's entire `model` object, so any `effort` level stored on the agent is dropped, and this session runs at the default effort level of `claude-sonnet-5-6`. To choose a level, put `effort` inside the override's `model` object. The API answers with a 400 error if the model doesn't support that level.
3. Pass `None` (JSON `null`) for `system` to clear the prompt. Omitting the key would do the opposite and keep the agent's prompt.
4. Leave out `tools`, `mcp_servers` and `skills`, which the session then inherits from the agent version.
5. Read the outcome from `override_session.agent`, the resolved configuration with your changes in place. Its `id` and `version` still name the agent you started from.

The `None` technique from step 3 works for `system` and for `skills` with no conditions attached. It never works for `model`: every session requires one, and a null value produces a 400 `agent_model_required` error.